Four checks are worth running on a list of tools before handing it to a Claude Managed Agents (beta) agent as custom tools, meaning tools executed by your own code. Does any tool repeat an identifier already used on that agent? Is any tool missing descriptive text? Does a schema use `$ref` or another reference keyword anywhere, or `oneOf`, `anyOf`, or `allOf` at its top level? Does the total exceed 256 entries? A yes to any of these breaks the rules for `name`, `description`, `input_schema`, or the `tools` array respectively, and the declarations have to be fixed first.